After `openssl req -x509` writes `tls.crt` and `tls.key` for the dispatcher in self-hosted Claude Managed Agents (EC P-384, 825 days, names `cma-dispatcher.cma.svc` and `cma-dispatcher.cma.svc.cluster.local`), the certificate is stored twice in Kubernetes and the local key file is deleted:

```bash
kubectl -n cma create secret tls cma-dispatcher-tls --cert=tls.crt --key=tls.key --dry-run=client -o yaml | kubectl apply -f - &&
kubectl -n cma create configmap cma-dispatcher-ca --from-file=ca.crt=tls.crt --dry-run=client -o yaml | kubectl apply -f - && rm -f tls.key
```

The dispatcher serves this certificate and the sandboxes trust it. The two objects are the Secret `cma-dispatcher-tls` and the ConfigMap `cma-dispatcher-ca`.